# Worked example: a serverless incident server and a laptop agent

A team wraps its incident tracker in an MCP server that runs as stateless serverless functions, with no outbound HTTP and no long-lived connections. The agent that reacts to incidents runs on a laptop behind NAT. The team uses the Model Context Protocol's Events extension as accepted in SEP-3415 (created 2026-10-05, Final; the current specification overrides it where they differ).

**Which modes must the server build?** The extension mandates none of them and is itself opt-in. Each mode has a price for implementers. Push requires a held connection, webhook requires outbound HTTP plus SSRF hardening, and poll requires a history or a buffer. This server cannot meet the first two demands, so the team plans for a history or buffer and advertises poll.

**Does poll suit both ends?** It does. Poll is the floor mode, working for a server of this kind and for a client with no public endpoint. The team accepts that the polling interval bounds how quickly the agent learns of an incident.

**How does the agent watch two regions?** It holds two subscriptions to `incident.created` with different `region` arguments and sends two `events/poll` requests, since a request carries only one subscription. With `region` annotated as `"x-mcp-header": "Region"`, one of them looks like this over Streamable HTTP:

```http
POST /mcp HTTP/1.1
Mcp-Method: events/poll
Mcp-Name: incident.created
Mcp-Param-Region: us-west1
```

HTTP/2 multiplexing keeps separate requests cheap. With many subscriptions on HTTP/1.1, coalescing would belong at the transport. The unbatched design means the agent has no differing `nextPollMs` values to merge within one request, no partial-failure results, no per-entry error routing and no duplicate IDs to handle.